**`client.beta.organization.external_storage.activate()` in Python**

This Anthropic Python SDK method takes the ID of an External Storage, which is Anthropic's record of your bucket, and sends an Admin API request with no body. Anthropic then checks the setup of your Google Cloud Storage bucket for customer-owned storage, part of Enterprise Frontier Safeguards (beta) on Claude Platform. When all checks pass, `status.type` reads `available`.

```python
client = anthropic.Anthropic()

storage = client.beta.organization.external_storage.activate(
    "estrg_01SDCCSbTxrXDpWc1phhtcfK"
)

print(f"status: {storage.status.type}")
```